REVIEW.md in anthropics/terraform-provider-anthropic sets conditions before a new plan-time error counts as the allowed case of an error moved from apply to plan. One condition is that the apply fails for everyone, so a limit that differs by organization, platform or enabled feature does not qualify. Another is that the pull request shows the failure on the base branch, which review treats as the released provider. Two forms of evidence are accepted: the configuration together with the API's error, or a test that pins the failure.